Vibecode, the platform for building mobile apps from a phone, plans to integrate new models immediately as Anthropic releases them. According to Anthropic's case study, the company expects Claude to remain at the core of its product and to use Claude to create customized subagents and skills.